Finding an asset in a data catalog, tracing where it came from or where it flows, and updating its metadata can each be done from Claude Code with a natural language request. The first is covered by semantic search across the catalog, the second by upstream and downstream lineage traversal, and the third by asset metadata updates. All three are core capabilities of the Atlan plugin for Claude Code.